**Q: After how many days does Anthropic purge Security posture attestations? I need a number for our records.**

Retention here is tied to events, so there is no day count to record. An attestation on the Security posture page in claude.ai states how your organization stands on a security control. Anthropic keeps both of its parts, the fields (control, value, dates, attesting account) and the comment (the saved written answer), until someone clears the attestation or Anthropic deletes the data along with your organization.

Some other events can alter what is held. For example, attesting to the same control again replaces the fields if the save goes through. Reaching the attestation's end date, by contrast, removes nothing.